**CLAUDE.md size guideline in Claude Code**

CLAUDE.md, the persistent context that Claude Code loads every session, should be kept under 200 lines as a rule of thumb. If the file is growing, there are two remedies. Reference content can move into skills, which load on demand, or the file can be split into `.claude/rules/` files, which can be scoped to file paths.